**Scheduling Binder Gauntlet steps: a decision guide by hardware**

Binder Gauntlet is Anthropic's guide, in the `anthropics/life-sciences` repository, to designing and checking de novo miniprotein binders with Claude Code. How many of its steps to run at once depends on the hardware, and its step catalogue gives these rules.

**One GPU.** Keep to a single GPU step at any moment. While it runs, do the work that needs only a CPU: read earlier results, run the `binder-gauntlet` skill's checks, and work on the report.

**Several GPUs in one machine.** The steps are independent, so several can be started in the background. They can be different batches of candidates, or different structure predictors working on the same batch. The ceiling is the number of GPUs available.

**A cluster.** The same independence holds, up to the GPUs available or the number the quota allows. Submitting beyond that limit gains nothing, because the extra jobs only wait as `Pending` while their deadlines run down.

Two pieces of work keep their shape on any hardware.

*Structural controls.* The skill asks for the binder folded alone, a shuffled-sequence control and the target's natural partner as a positive reference. Each is a small FASTA file handled as a further run of step 3, complex re-prediction, and the catalogue says to batch them together and not to launch one run apiece.

*The final pass.* Step 6, which puts the thirty or so selected designs through a predictor held back from the screening, is one run. The catalogue's typical time is well under an hour at that size. Like all of its times, this is an order of magnitude that varies with tool, build, GPU and lengths.